Hana's homemade Slack bot keeps receiving the same mention more than once. Her handler uploads a file and waits for the whole analysis before it responds to Slack.

Slack retries any event that is not acknowledged within three seconds. Bolt for Python, Slack's official app framework, passes an `ack` callback into every handler, and calling it tells Slack the event arrived. The Claude Cookbook's Slack data analyst bot for Claude Managed Agents (April 8, 2026) calls `ack()` first. It then moves the slow work (file upload, session creation and streaming) into `start_analysis` on a background thread:

```python
@app.event("app_mention")
def on_mention(event, say, ack):
    ack()
    channel = event["channel"]
    thread_ts = event.get("thread_ts") or event["ts"]
    question = event["text"].split(">", 1)[-1].strip()
    slack_file = (event.get("files") or [None])[0]
    say(text="On it. Analyzing now.", thread_ts=thread_ts)
    threading.Thread(target=start_analysis, args=(channel, thread_ts, question, slack_file)).start()
```

The handler therefore returns within Slack's limit while the analysis continues.